Verbs in an abstract can tell a reader what kind of project a paper reports. Words such as "solves," "addresses" and "improves" point to an application; "enables," "provides" and "makes it possible to" point to a technology; "reveals," "demonstrates" and "shows that" point to basic science. Conveying the evaluation framework implicitly through such word choice is the approach to abstracts recommended by the Optimization Function Selection skill, part of the bio-research plugin in Anthropic's knowledge-work-plugins repository.